**Database restores and pauses**

A database restore on a self-hosted Claude Managed Agents server discards any pause request that is newer than the backup. The same holds for a forced stop of a work item made after the backup was taken. With those records lost, agents can work again, so a pause doesn't by itself survive a restore from an older backup.